More than one settings level can contribute text to Claude's instructions under Claude Tag, and the pieces are joined starting from the broadest level. Tracing them therefore takes a list: one entry per contributing level, in joining order, with no entries at all if none contributes. The Anthropic Terraform provider exposes that list as `sources.instructions`, a read-only attribute of `anthropic_beta_claude_tag_slack_workspace`.